A pinned message in a toy manufacturer's Slack asks staff to "please check with IT before adding Claude anywhere". Few people read it, and Claude turns up in new public channels each week. The request can't be enforced that way, because any member can invite Claude to a public channel.

Claude Tag supports an approved-channels model in two parts. First, turn Claude on explicitly in each approved channel by setting it up with `enabled` set to `true` through the Claude Tag API (beta, Claude Enterprise organizations only), and attach the Bundles (named sets of access) that it needs. Second, make off the default, which includes an organization owner turning off **Enable Claude Tag in Slack** in claude.ai.

Keep that order. The steps that turn Claude off by default affect channels that are in use, so the approved channels must be turned on before those steps begin.